`agents.update()` edits a stored `multiagent_20261001` block in place when the Claude Managed Agents (beta) agent already has that type and the update sends the same type. The merge proceeds level by level, and each omitted key keeps its stored value. Every object in the request needs its `type`, as both the outer block and the `workflows` member show here:

```json
{
  "multiagent": {
    "type": "multiagent_20261001",
    "workflows": {"type": "disabled"}
  }
}
```

Members of the block that this request doesn't mention stay as they were stored.